**Q: Once the underlying problem is solved, does a disabled Claude API trace destination come back automatically? How long do these switches take?**

You have to enable it yourself. After fixing the cause, open the OpenTelemetry settings page in the Claude Console with the **Workspace** filter on **All** and click the destination. Use **Send test** to confirm that the fix works, and then click **Enable**. Span export starts again within about a minute.

Turning export off has a similar delay: after you disable or delete a destination, deliveries stop within about a minute, so a few requests can still arrive in that time. Spans that the API dropped during the disabled period aren't sent afterward.